A developer who needs to write eval cases or rubrics for a shopping or merchant agent, or to decide how an eval suite runs, has a Claude Code skill meant to load for that work. That skill explains how a behavioral eval case is shaped, which rules govern authoring, how code graders and judges score, what run pattern to follow, and how poisoned fixtures are used. It is named commerce-evals and belongs to the commerce-builder plugin in anthropics/commerce-agents on GitHub.